Leaving a company out of a peer group is preferable to forcing in one that compares poorly. A finished comparable company analysis is also checked to confirm that every company in it is truly comparable and that its figures cover consistent time periods. The preference for exclusion is the principle called "Comparability is king", and the two checks are output checklist items, all from the comps-analysis skill in Anthropic's financial-services GitHub repository.